**Rule R6 and the tier documents in `k12-lesson-differentiation`**

R6 is a rule of the `k12-lesson-differentiation` skill in Anthropic's anthropics/k12-teacher-skills repository, and it means same context and same core tasks across tiers. The skill writes a file called `differentiation.json`, whose `documents` array holds a teacher plan and three student tier documents (`worksheet_group_a`, `worksheet_group_b` and `worksheet_group_c`). Under R6 those three tier documents differ only in their scaffolding blocks and their extension blocks.